Spotting the differences between two pictures, comparing several of them, or reading an ordered series like a document's pages does not require a separate call for each picture. Claude's vision capability considers several images together when they arrive in the same request. On the Claude API, a developer gets this joint analysis by placing more than one `image` content block in a single request.